In the Claude Messages API, `container.skills` holds the list of Agent Skills (packages of instructions and resources) for a request. Every entry identifies one Skill with two values, `type` and `skill_id`. Filling in this list is only half of the setup. The request must include the code execution tool as well, because that tool's container is the place where the Skills run.